**I assumed our OpenTelemetry feed from Claude for M365 was a full transcript, but I can't find what Claude wrote back. Which attribute holds the reply?**

None does. With the standard custom collector setups for Claude for Excel, PowerPoint, Word, and Outlook, the text of Claude's replies is not included, so a session rebuilt from spans has no assistant responses. You do get the prompt in `user.message` on each `agent.query` span (the root span of a turn), and `tool.input` and `tool.output` on the `agent.tool_execution` spans.

A collector delivered by an administrator-managed settings document, such as the one Claude for Government delivers, follows different rules: the add-in includes only the content categories the administrator selected.